A public company's general counsel writes that the directors must approve a financing and adds, "need this before market open." A colleague's rush request for a routine officer appointment went through, and he asks why his halted.

In the corporate-legal plugin (anthropics/claude-for-legal), the written-consent skill's "Major action + urgency = stop" gate triggers only when two conditions both hold. First, the action is a major one-off: M&A, financing, dissolution, capital structure change, change-of-control provision, director election tied to a financing or M&A, material real estate transaction, or anything that will appear in a future financing or M&A data room. Second, the request contains an irreversibility signal, meaning phrasing that commits the consent to signature on the same turn, such as "send for DocuSign" or "sign today".

His request met both conditions. The colleague's met only the second.